**AWS account preparation before routing Claude Code to Bedrock**

Permissions on inference profiles alone are incomplete. The `foundation-model/anthropic.*` ARNs must be covered in addition to `inference-profile/us.anthropic.*`, and each set needs `bedrock:InvokeModel` plus `bedrock:InvokeModelWithResponseStream`. Separately, someone has to submit Anthropic's use case form once for the account, from the Model catalog in the Bedrock console. Both pieces are required by a Claude apps gateway that uses Amazon Bedrock as its upstream model provider.